If your product currently lives on a domain that a hosting service shares among its customers, get a domain of your own before publishing a Sign in with Claude OAuth app (beta). The shared one doesn't qualify. Find out, too, whether you can edit the new domain's DNS records, because publishing can ask for a record that proves control; that access is unnecessary only when your organization has proven the domain before. These requirements apply to the app's homepage, which must be set before you publish.